Before Claude can process a prompt, the prompt's series of characters has to be encoded into a series of smaller building blocks. Some blocks match complete words, some match fragments of words known as subwords, and some match single characters. In the case of Unicode, a block can be as small as a byte. These building blocks, the smallest individual units of any language model, are called tokens.